**Runbook review: cleaning up our plugins in Anthropic's directory**

A teammate drafted a checklist for tidying the team's plugin entries in the developer portal at claude.ai/directory/manage, which manages submissions to Anthropic's directory. The reviewer's comments follow each line.

> 1. Withdraw the abandoned drafts.

A draft that was never submitted has a different control. Open it from **Submissions** and select **Delete draft**, and it leaves the list. **Withdraw submission** applies to a submission that is in review and was never published.

> 2. Delist the plugin with the outdated instructions, fix it, and put it back.

Please rewrite this line. We want to change what is listed, not remove it, and the way to do that is to update the published plugin. Merge the fix to the tracked branch, where the directory looks for new versions, and raise `version` if our `plugin.json` sets it.

> 3. Delist the retired plugin. Current users won't notice.

They may well notice. After a live plugin is delisted, people who installed it get no further updates, and their copy may be removed. Add a step to read the plugin's **Usage** tab first. For a published plugin, that tab shows installs, versions, runs, and error rates, which gives us a picture of current use.

> 4. Select **Delist plugin** and mark the task done.

Name the location, which is the menu in the plugin page's header. Selecting the control only makes a request, and the same menu reads **Delist requested** while the request is pending. Keep the task open while that label is showing.